A mobile game studio asks its coding agent for a third export format and gets a near copy of the two existing export functions. The system prompt describes the task and never says whose repository it is.

Claude Fable 5.2 pays close attention to who owns the code it works on, which explains the result. In Anthropic's tests on small coding tasks, the model tended to add to the existing structure when the prompt was silent on ownership or framed the code base as someone else's. It did so even when the addition duplicated existing code.

Told that the code base was its own, Claude Fable 5.2 acted differently: it often consolidated duplicated code and sometimes made related fixes that nobody requested. The studio can choose between the behaviors by deciding whether the prompt names the model as the owner.